Cortex Appsec is one of the components included in the Cortex AppSec (Palo Alto Networks) plugin for Claude Code. In the "What's included" part of the plugin's page in the Claude plugin marketplace, this component carries the label "Sends data to another service." The component's name is written with a lowercase "s" in "Appsec," while the plugin's own title spells it "AppSec."